Base44's internal teams rely on Claude for operational tasks as well as for the company's app-building product. Anthropic's case study gives marketing emails as the example: they previously required multiple tools and iterations, and they are now drafted and coded in one place. The case study presents this as a sign that Claude's impact at Base44 extends beyond the core product.